"Please continue." A catalog-cleanup script for a furniture retailer has sent that message a dozen times, and the agent still hasn't touched another product listing. The last idle event shows `stop_reason.type` set to `budget_reached`.

That value means the Claude Managed Agents session (a beta feature) paused because its tracked list cost reached the budget set for it. No event that the script sends will resume a session in this state, so retrying `user.message` can't help.

The fix is on the budget itself, and there are two options: change it to a value above the list cost already consumed, or remove it. The paused work then resumes automatically, with no extra message needed. A new value that isn't above the consumed cost doesn't meet the condition. Budget amounts are written in cents, so "500" is $5.